# Questions before adopting Claude Opus 5.6

**How long will the model be available?**
Claude Opus 5.6 (`claude-opus-5-6`) came out on December 21, 2026. Its status is Active (latest), and the earliest possible retirement date is December 21, 2027, one year after release.

**How recent is its knowledge?**
Its reliable knowledge cutoff is October 2026. That term means the date through which a model's knowledge is most extensive and reliable. Claude Sonnet 5.6 has the same cutoff, whereas Claude Fable 5.2 and Claude Haiku 5.5 have June 2026.

**Is there a data retention condition?**
Yes. The model requires 30-day data retention unless your organization is eligible to use it with zero data retention. The Claude API answers a request that doesn't satisfy this with a 400 error. Check the model-specific data retention requirements first if you use zero data retention or a cloud platform.

**Can Claude tell me what would break without changing my files?**
The `/claude-api` command lets Claude help you build with the model. For a report with no edits:

```text
/claude-api list what breaks moving to claude-opus-5-6. Don’t edit code.
```

**What else does that command do?**
It can migrate an existing project, revise a project's prompts for the model, or build a small new app:

```text
/claude-api migrate this project to claude-opus-5-6
```

```text
/claude-api update this project’s prompts for claude-opus-5-6. Only fix behavior that I confirm.
```

```text
/claude-api build a small app that uses claude-opus-5-6
```